# How to Check a Zoom Meeting SDK Signature

The partner-built Zoom plugin for Claude, published in Anthropic's knowledge-work-plugins GitHub repository, names signatures as the most common root cause of Zoom Meeting SDK problems. These steps follow its Meeting SDK reference on forum questions.

**Step 1: Take stock of the auth inputs.** The reference lists `sdkKey`, `sdkSecret`, `meetingNumber`, `role`, `passcode` and `zak`. The last one applies when the user starts the meeting as host.

**Step 2: Confirm where the signature is made.** It must be generated server-side only. The SDK Secret (`sdkSecret`) belongs on the server and must never be exposed in browser or mobile client code.

**Step 3: Compare the payload with the expected fields.** A Meeting SDK signature payload uses these six:

```text
sdkKey
mn
role
iat
exp
tokenExp
```

The meeting number goes into the payload under the short name `mn`, while the list of auth inputs calls it `meetingNumber`.

**Step 4: Rule out the typical mistakes.**

- The meeting number has the wrong format because it contains non-digit characters. Strip the formatting.
- The `exp` value is too long or too short.
- The client and server clocks are skewed.
- The Meeting SDK signature has been mixed up with REST API OAuth or JWT app-type tokens. These are different things.

A developer who already holds an OAuth token for Zoom's REST API should look closely at the last item, because that token is not the Meeting SDK signature.